**Q: Surely the client has to tell us it's a "housing case" or a "family case" before the legal-clinic intake can start?**

No. Step 1 of the `/legal-clinic:client-intake` workflow, in Anthropic's claude-for-legal repository, is practice area routing, and it assumes that clients know their problem but may not know the legal category. The intake opens with: "Tell me what's going on — what brought you to the clinic today?" The answer determines which intake template is used.

A problem can also land in more than one area. If the clinic handles multiple areas and the problem spans them, such as a housing client mentioning immigration status or a family client mentioning domestic violence, the skill tells Claude to note all the relevant areas.